# Reference: the tools of the Airwallex Developer MCP server

Airwallex Developer is a Model Context Protocol (MCP) server, offered as a connector in the Claude marketplace, through which developers can use Claude to integrate with the Airwallex Platform. Its marketplace page names 12 tools, in this order:

1. `create_transfer`
2. `list_transfers`
3. `simulate_transfer_result`
4. `list_beneficiaries`
5. `get_fx_quote`
6. `list_global_accounts`
7. `get_balances`
8. `simulate_create_deposit`
9. `create_payment_link`
10. `list_payment_links`
11. `search_public_docs`
12. `read_integration_best_practices`

**Transfer tools.** Three of the names concern transfers, and they open the list: `create_transfer`, `list_transfers` and `simulate_transfer_result`.

**Payment link tools.** Two names concern payment links: `create_payment_link` and `list_payment_links`. Transfers and payment links therefore both have a create tool and a list tool, but only transfers have a third tool whose name begins with `simulate_`.

**Naming pattern.** Every tool name starts with a verb. Four begin with `list_`, covering transfers, beneficiaries, global accounts and payment links. Two begin with `create_`, two with `get_` (`get_fx_quote` and `get_balances`), and two with `simulate_`. The final two names, `search_public_docs` and `read_integration_best_practices`, are the only ones that start with `search_` and `read_` respectively. Those groups of four, two, two, two, one and one account for all 12 tools.